**Surely broader approval rules are always the safer choice for an unattended agent? I plan to have Claude Fable 5.2 ask before contacting anyone.**

Broad rules can stall normal work, so name the specific actions you want double-checked. Anthropic tested Claude Fable 5.2 on simulated tasks where nobody was available to approve anything. One system prompt rule listed "sending messages to people outside this conversation" among the steps needing approval. With it, the model held back about half of its routine requests to colleagues and other teams.

Your planned rule is close to that one. If the agent needs to ask another team ordinary questions to get its job done, decide which kinds of message actually warrant a second look and list only those in the approval rule.